Task `inputRequests` in the Model Context Protocol (MCP) Tasks Extension share structural similarities with the multi round-trip requests of SEP-2322, yet SEP-2663 (created 2026-04-27, status Final, a historical record) defines them as a distinct mechanism. A client discovers them by calling `tasks/get` and fulfills them by calling `tasks/update`. It does not answer them by retrying the original method, such as the `tools/call` request that produced the task.